**Getting a valuation model delivered as a file**

An associate at an advisory boutique spends many evenings rebuilding the same kinds of spreadsheets: a discounted cash flow one week, a leveraged buyout the next. She asks whether an agent could produce these as an actual workbook instead of numbers pasted into a chat.

The Model Builder managed-agent template does this. It lives in Anthropic's GitHub repository anthropics/financial-services, in the directory `managed-agent-cookbooks/model-builder`. It covers four model types: DCF (discounted cash flow), LBO (leveraged buyout), 3-statement, and comps (comparable companies). Each is built as a file artifact, so the result is a file. One of the template's leaf workers, `builder`, writes it to `./out/model.xlsx`. A platform team deploys the template as a Claude Managed Agent behind its own workflow engine.